Reading a response header or the HTTP status code from a Claude API call takes one extra word in C#. A plain `client.Messages.Create(parameters)` in the Anthropic C# SDK hands you a deserialized `Message`. To look at HTTP details instead, add a prefix ahead of the method call, on either the client or a service. In this example, `client` is an `AnthropicClient` and `parameters` is a `MessageCreateParams`:

```csharp
var response = await client.WithRawResponse.Messages.Create(parameters);
Console.WriteLine(response.StatusCode);
var headers = response.Headers;
```

The inserted prefix is `WithRawResponse`.